Company policy at a parcel-locker operator sends all mobile traffic to an in-house gateway hostname. The iOS team hopes to drop its Claude API key by having each installed app prove itself genuine, while still addressing Claude requests to that gateway.

The proof mechanism they have in mind is App Attest, in which an iOS or macOS installation is verified by Apple's App Attest service and receives a short-lived access token from Anthropic. It comes with one condition on the destination: App Attest authentication is available only when the app sends its requests to the Claude API at `api.anthropic.com`.

To use it, the team points the app's Claude requests at `api.anthropic.com`, straight from the device, with no proxy to operate. The app uses the Claude for Foundation Models Swift package, which is in beta and requires the OS 27 betas.